**Q: The pane from a mod I use in Claude Code is too cramped. Can I make it bigger, and is there a limit?**

You can resize it from the keyboard. Give the pane keyboard focus, for example with Ctrl+X then Tab, and press Ctrl+X followed by an arrow key. Left or Up gives the pane more room, and Right or Down gives that room back.

There is a limit when the pane is a sidebar. In a wide fullscreen terminal, Claude Code draws a mod's pane beside the transcript, and there it stops widening at 45% of the terminal's width. In other cases the pane is a framed region above the prompt.